**Connected fine, then refused on a later call**

An MCP server may accept an agent at connection time and reject its token during a later tool call, or a valid token may be unobtainable at that point. With a `wag` credential, which gives Claude Managed Agents their own identity through workload authorization grants (beta), such a failure is reported on the tool result. Look for an `agent.mcp_tool_result` event whose `is_error` field is set, reading it as `IsError` in C# or Go and `isError` in Java or PHP.